**One shared link, a separate login for each user**

For every teammate to log in to a remote machine under their own account, a shared Claude Desktop link should name the host with no username. Write `build.example.com` instead of `dev@build.example.com`. Both forms, `host` and `user@host`, are valid and follow the format of the **SSH host** field in Claude Desktop, but the bare host is the right choice for a group. The value belongs in the `ssh_host` parameter of a `claude://code/new` SSH link, which requires Claude Desktop v2.110.0 or later.